Amara is laying out the message panel in a Windows app for an online book club. Each bubble needs a sender, a time and the text, her own messages should sit on the right, and private notes should look different from group messages.

Every incoming message in the Zoom Video SDK for Windows arrives in the `onChatNewMessageNotify` callback as an `IZoomVideoSDKChatMessage`. The Zoom plugin's Windows API reference, from the partner-built plugin in anthropics/knowledge-work-plugins, lists what it exposes. `getMessageID()` and `getContent()` return `const zchar_t*`. `getSendUser()` and `getReceiverUser()` return `IZoomVideoSDKUser*` objects for the sender and the receiver. `getTimeStamp()` returns a `time_t`.

Two `bool` methods settle the styling. `isSelfSend()` tells Amara which bubbles belong on the right, and `isChatToAll()` separates group messages from private ones. She can display the sender with `getUserName()` on the object from `getSendUser()`.